**Q: I've got allow and deny working in my TypeScript Claude Agent SDK app. How do I add a "don't ask me again" option?**

Destructure `suggestions` from the third argument of `canUseTool`, defaulting to an empty array because it is optional. Keep the ready-made `PermissionUpdate` entries whose destination is `localSettings`, and return them as `updatedPermissions`:

```typescript
canUseTool: async (toolName, input, { suggestions = [] }) => {
  const choice = await askUser(`Allow ${toolName}?`, ["once", "always", "no"]);

  if (choice === "always") {
    const persist = suggestions.filter(
      (s) => s.destination === "localSettings"
    );
    return {
      behavior: "allow",
      updatedInput: input,
      updatedPermissions: persist
    };
  }
  if (choice === "once") {
    return { behavior: "allow", updatedInput: input };
  }
  return { behavior: "deny", message: "User declined" };
};
```

The rule is written to `.claude/settings.local.json`, and `askUser` represents your own UI. Skip the always-allow choice for any request whose options carry `suppressAlwaysAllowRule: true`, a hint that requires Agent SDK v0.3.268 or later.